A student hosts her class project, a web page with an embedded Zoom meeting, on GitHub Pages. Virtual backgrounds are missing, and the host gives her no way to set response headers.

Virtual backgrounds require SharedArrayBuffer, a web API that enables shared memory in JavaScript. For platforms that don't allow custom headers, the Zoom plugin in Anthropic's knowledge-work-plugins repository points Meeting SDK Web developers to a service worker method, using the coi-serviceworker project at github.com/gzuidhof/coi-serviceworker. She places `coi-serviceworker.js` in her root directory and loads it ahead of everything else:

```html
<!-- Add before any other scripts -->
<script src="coi-serviceworker.js"></script>
```

This works on static hosting without header control, and the plugin's reference classes it as a permanent method. It has two costs: it adds slight overhead, and it requires service worker support.